**Which tools does the BusyCal plugin give Claude for looking things up?**

For browsing and searching, the BusyCal plugin for Claude lists seven tools: `list_accounts`, `list_calendars`, `selected_items`, `query_items`, `query_events`, `query_tasks` and `open_item`. Going by their names, the two `list_` tools cover accounts and calendars, while the three `query_` tools search items in general, events, and tasks respectively. The remaining two, `selected_items` and `open_item`, deal with selected items and with opening an item. These tools support the plugin's search of events and tasks, which runs through BusyCal on your Mac.